An engineer at a garden supply shop notices that her product-advice bot keeps retrieving the least relevant passages. Her code picks the largest score, yet the paragraph she knows is correct comes back with 0.017.

Her vector database is reporting cosine distance, not cosine similarity. Claude Academy's "Building with the Claude API" course points out that this term often appears in vector database documentation, and defines it this way:

```
cosine distance = 1 - cosine similarity
```

Cosine similarity is the cosine of the angle between two vectors, and values close to 1 mean high similarity. Cosine distance runs in the reverse direction: values close to 0 mean high similarity, and larger values mean less similarity. A similarity of 0.983 equals a distance of 0.017, a very close match. In her retrieval-augmented generation (RAG) pipeline, she should select the chunk with the smallest distance for the prompt to Claude.